**Starting a Claude OAuth flow from a `POST` route**

An app's route that starts sign-in or Linked billing approval in Claude Platform OAuth (beta) may expect a form submission, for example a `POST`. In that case, drop the `<a>` element, add a form, and set the form's action to the route. The logo, the wording and the CSS carry over unchanged. The element that holds them inside the form is a `<button>` with `type="submit"` and the `claude-button` class.

```html
<form action="/claude/billing/link" method="post">
  <button type="submit" class="claude-button">
    <!-- inline logo SVG -->
    Link your Claude organization
  </button>
</form>
```